**Q: I switched off Artifacts in Claude Code's `/config` and my `disableArtifact` line vanished from settings. Bug? Also, can I turn artifacts off for only one run?**

That behavior is intended. When you turn the **Artifacts** row off in `/config`, Claude Code writes `enableArtifact` to your user settings (`~/.claude/settings.json`) and clears `disableArtifact`, which is the deprecated key that `enableArtifact` replaced. The Artifact tool, which publishes session output as a private web page on claude.ai, is still off. It is now controlled by the current key.

For a one-time change, set `CLAUDE_CODE_DISABLE_ARTIFACT` to `1`. That turns the Artifact tool off for one session, so you don't need to edit a settings file.